Azure region is a choice you make when creating or selecting the Foundry resource that will hold your Claude deployments in Microsoft Foundry. Pick a region in which the Claude model you intend to use is available. You have two ways to get the resource: follow Microsoft's instructions for creating a Foundry resource directly, or create a Foundry project, which produces a resource for you.